A cached availability table says that a certain latency feature is unavailable for a Claude API workload. Dropping it on that evidence alone is a mistake, since a skipped change never reaches the eval and no measurement can overturn the call. The feature's current documentation page has to confirm it first. This rule belongs to the planning stage of the measured search, which otherwise takes in all levers (latency changes) that suit the workload's shape, those the user asked for, and newer ones.